An identity engineer at a regional bank, Kwame, has created a Claude application in his Microsoft directory. It is still an empty shell, and he needs to tell Microsoft which service it represents and where the login page is.

That information goes into the SAML settings of the application. For Claude single sign-on (SSO) with Microsoft Entra ID, he opens the application, clicks **Single sign-on → SAML**, and fills in three fields under **Basic SAML Configuration**:

- **Identifier (Entity ID):** copied from the WorkOS setup flow
- **Reply URL (ACS URL):** copied from the WorkOS setup flow
- **Sign-on URL:** `https://claude.ai/login`

The WorkOS setup flow lives in Claude's Identity and access settings. Kwame's bank has an Enterprise plan, so he finds it at claude.ai/admin-settings/identity, as Team plans do; Console organizations use platform.claude.com/settings/identity.